**`browser_toolset_20260801` and `computer_toolset_20260801`: no automatic downscale**

`browser_toolset_20260801` (browser use) and `computer_toolset_20260801` (computer use) reject a screenshot that exceeds the model's image limits when it is returned as a `tool_result` in the Claude API. They do not resize it. Earlier computer tool versions downscale the screenshot like any other image. The limits are 2576 px and 4784 visual tokens (image cost units) on Claude 4.7 and later models, and 1568 for each on all other models. With any version, resize the screenshot first and scale Claude's coordinates back to the screen.